**Q: I figured I could type anything after `!scheduled` to filter the list. `@Claude !scheduled weekly` got me usage instructions, and `@Claude !scheduled weekly reports` got a regular chat answer. Why?**

In Claude Tag, `!scheduled` lists a Slack channel's routines (scheduled jobs, watched channels, and other standing work), and what it accepts after the command is a channel mention or a channel ID.

Your two messages hit two different rules. When a single word follows `!scheduled` and it isn't a channel mention or ID, Claude replies with how to use the command. When two or more words follow, the message becomes an ordinary prompt and starts a normal turn.

Send `@Claude !scheduled` alone for the current channel, or `@Claude !scheduled #other-channel` for another one.